**Does thinking eat into the task budget, or is it tracked separately?**

Thinking comes out of the same pool as tool calls. A Claude API task budget (beta, header `task-budgets-2026-03-13`) covers thinking, tool calls, tool results and output across an agentic loop. Take Anthropic's example, which sets `task_budget: {type: "tokens", total: 100000}` and offers a single `bash` tool. Asked to audit a repository, Claude first thinks about checking dependencies, then emits a `tool_use` block that runs `cat package.json && npm audit --json` and stops with `stop_reason: "tool_use"`. The thinking and the tool call together come to 5,000 generated tokens, so the countdown ends that request near 95,000.